The `anthropic_skill` resource of the Anthropic Terraform provider handles two kinds of edit to a Claude skill (a directory of files with `SKILL.md` at its root) differently. When a file changes, it publishes a new version of the skill. When the `name` in `SKILL.md` changes together with its directory, it replaces the skill instead of adding a version. The name in question is a line such as this one in `SKILL.md`:

```
name: sql-style
```